**Jira Cloud metadata endpoints: priorities, resolutions, statuses and labels**

`GET /rest/api/3/priority/search` and `GET /rest/api/3/resolution/search` are paged endpoints for Jira Cloud priorities and resolutions; the older list-all endpoints for both are deprecated. The jira-api skill in Anthropic's claude-tag-plugins repository lists them next to four related lookups. `GET /rest/api/3/issuetype` returns all issue types. `GET /rest/api/3/status` returns all statuses, and `/rest/api/3/status/{idOrName}` returns one. `GET /rest/api/3/statuscategory` gives the `To Do` / `In Progress` / `Done` rollups, while `GET /rest/api/3/label` pages through all labels.